**Q: Steps to create a Claude whiteboard from the Artifacts tab? My app has the new look.**

There are three steps for Claude Whiteboards, which is in beta:

1. Get to the Artifacts tab. With the new look, open "Library," click "New," and select "More." Without it, go to the Artifacts tab directly.
2. Select the Whiteboards tile. Its label is the singular "Whiteboard."
3. Describe what you want to work through. You can also dictate it into the chat box and then send it.

On an Enterprise plan, the feature is off by default until it's turned on in Organization settings > Artifacts.